Before any math items are designed, two things are settled without comment to the teacher. The file `references/math.md` must be read, since item design that skips it counts as a critical failure. Claude also looks for Learning Commons Knowledge Graph tools, `find_standard_statement` being one example, although their absence takes nothing away from the skill, which functions fully either way. Together these two actions make up Step 0 (Route) of `k12-check-for-understanding`, a skill in Anthropic's anthropics/k12-teacher-skills repository.